**Tinysend (Claude marketplace plugin)**

Tinysend is a plugin listed on the Claude marketplace. Its listing describes it in one line: "Write, send and follow your tinysend newsletters." A person who adds it to Claude can therefore compose newsletters on tinysend, send them out and keep track of them. The maker named on the listing is system operator.